Production readiness is not promised for the feature that lets people sign in to an app with Claude: it might not suit production use, and an endpoint, a parameter or a behavior that an integration relies on can change during the beta. The software is prerelease, governed by the Service Specific Terms together with an agreement with Anthropic such as the Commercial Terms of Service. Anthropic's name for this status, which signing in with Claude holds, is Beta Service.